A warehouse robotics firm uses Claude Platform on AWS for a maintenance troubleshooting assistant, with one workspace per region. The cloud architect has two goals: hold the encryption keys in the firm's AWS setup, and see a record when Anthropic staff access data.

For Enterprise Frontier Safeguards (EFS), Anthropic's beta Zero Data Retention offering, Claude Platform on AWS makes customer-managed encryption keys available with AWS KMS. Attaching a key is permanent and turns off some features, so the architect should check those beforehand.

The second goal maps to Access Transparency, which records access to customer data by Anthropic personnel for everything it covers. On Claude Platform on AWS, it turns on for one workspace at a time. Having it on for the European workspace doesn't turn it on for the others, so the architect checks each one. The setup guide is "Set up Enterprise Frontier Safeguards on Claude Platform on AWS."